Copy Any Design, the plugin in the Claude marketplace that rebuilds a website's design with the user's name and words, needs a WeInc account. A user who does not have one yet can create it for free at the point when Claude asks them to sign in.